**I'm new to this and came across Vercel's v0 MCP server in the Claude marketplace. My impression is that you can send it prompts but you'd have to go elsewhere to see the app it makes. Is that right?**

No, previews are part of it. According to its Claude marketplace listing, v0 MCP, Vercel's official MCP server for its AI app builder v0, lets you get live previews of generated apps. The listing names four activities in total: importing designs, starting and managing chats, sending prompts, and getting those live previews. It says these are available "all in one place." The tool names line up with that description, and they include `getPreview`, `sendChatMessage`, `createChat` and `import-claude-design-from-url`.